**`thread_not_found` and turns that were served but never stored**

`thread_not_found` can follow a turn that reached you normally. In a message thread, the Claude API beta that stores each reply under its response `id`, serving a turn and storing it are separate outcomes. A response that ends in a tool call cut off by `max_tokens` is delivered but not stored, so a continue request pointing at its `id` gets the 404. The same code comes back when the thread has expired, or when a fallback model (one chosen through server-side fallback) wrote the previous response.